After matching prompts to API activity in her warehouse, data analyst Mei finds that some Claude Code turns show every request row two or three times. The inflated turns are the ones where a developer queued extra messages while Claude was working.

Her join key explains it. In Claude Code's OpenTelemetry events, `prompt.id` links the events produced while processing a prompt, but several `claude_code.user_prompt` events can share one. A prompt that Claude Code took from the queue during a turn has `delivery.mode` set to `mid_turn` and carries the `prompt.id` of the running turn. Joining on `prompt.id` therefore repeats that turn's rows for each `mid_turn` event.

The fix is to join only the `user_prompt` events that have no `delivery.mode` attribute. That attribute requires Claude Code v2.1.324 or later.